New kinds of response content can appear in the Claude API over time, and Rust code that inspects `message.content` has to allow for them. With the `anthropic` crate (the beta Rust SDK), naming `ContentBlock::Thinking`, `ContentBlock::Text` or any other set of current variants does not complete a `match`. Every such match ends with a catch-all, written `_ => {}` when the unnamed blocks should be ignored.

```rust
match block {
    ContentBlock::Thinking(block) => println!("Thinking: {}", block.thinking),
    ContentBlock::Text(block) => println!("Response: {}", block.text),
    _ => {} // the API can add variants
}
```